# Adapting the pattern: a slow build tool with Claude's async tools in Python

Suppose an agent on the Claude Messages API needs a `build_docs` tool that takes several minutes. Async tools, on models that support them, let the application run it in the background. The steps mirror the `run_tests` tool in Anthropic's example loop.

Its declaration needs nothing special. A background tool is an ordinary custom tool, written the same way as a quick one, and the wait tool sits beside it:

```python
tools = [
    {
        "name": "build_docs",
        "description": "Build the docs of one package. A build takes minutes.",
        "input_schema": {
            "type": "object",
            "properties": {"package": {"type": "string"}},
            "required": ["package"],
        },
    },
    {"type": "wait_20261101", "name": "wait", "max_wait_seconds": 600},
]
```

Validation comes before any work. If `package` is absent or isn't a string, the loop returns a `tool_result` block at once with `"status": "failed"` and the content `"Missing input: package"`.

Valid calls go to a thread pool, and each future is stored under the ID of the call that it serves:

```python
from concurrent import futures

executor = futures.ThreadPoolExecutor()
running: dict[str, futures.Future[str]] = {}

running[tool_use_id] = executor.submit(build_docs, package)
```

A build that raises an error is reported after the fact. That block also has `"status": "failed"`, and its `content` gives the exception's type and message.

One step is easy to miss when a real tool replaces a stand-in. Whatever the build prints is untrusted, so its angle brackets should be escaped before it reaches a `tool_result`. One way to do that, where `run_build` is your own function:

```python
def build_docs(package: str) -> str:
    output = run_build(package)
    return output.replace("<", "&lt;").replace(">", "&gt;")
```